**My coding agent on Claude Opus 5.5 runs a ten-minute test suite as a tool. That idle time seems perfect for compacting the conversation. Good idea?**

No, because the tool round is still open. While the suite runs, the last assistant turn holds a `tool_use` block that hasn't received its `tool_result`. Under the Claude API's preserved thinking, which Claude Opus 5.5 uses to check replayed `thinking` against the conversation that produced it, that assistant turn has to go back with its thinking intact. Never compact in the middle of a tool round.

Let the tests finish, send the `tool_result` along with the unmodified assistant turn, and compact after the round has completed. A simple guard is to skip compaction whenever any `tool_use` is still unanswered.